**Q: How do I track org services being added and removed?**

Use two activity types from the Compliance API endpoint `GET /v1/compliance/activities`. An explicit creation of an org service is logged as `service_created`, and a deletion is logged as `service_deleted`. Each has a `service_name` string with the org service's name, for example 'external:my-service', which lets you pair a creation with a later deletion.

Note the word "explicitly": `service_created` describes services created directly. A service can also be created implicitly in the request that creates a service key, and the `service_key_created` activity reports that case through its `is_service_created` boolean.

```
GET /v1/compliance/activities?activity_types[]=service_created
```